**Self-test: images, documents, files and versions on the Claude API**

Cover the answers and try each question first.

**1. A recipe app wants to send Claude photos of dishes and PDF cookbooks. Are both accepted?**
Yes. The Claude API takes images and PDFs as input, and each type has limits. The Vision documentation gives the supported image formats, the size limits, and resolution and token cost. The PDF Support documentation describes PDF handling capabilities and limits.

**2. Which identifier deals with expiration in the Files API?**
It is `expires_in_seconds`.

**3. Name the other jobs of the Files API.**
The Files API uploads files, downloads files and lets a message reference a file. It does so for a documented set of supported file types, so the app should confirm its types against that set.

**4. The team wants token counts from the platform. Does a tool exist for that?**
Claude Platform has a token counting API. Its usage and examples are at `https://platform.claude.com/docs/en/build-with-claude/token-counting.md`.

**5. The app is moving to a different Claude API version. Where does the team start?**
Every API version has a migration guide, and the API versions page at `https://platform.claude.com/docs/en/api/versioning.md` links to each one.

**6. True or false: knowing the image size limits is enough to validate the cookbooks.**
False. Image limits and PDF limits are documented separately, and the cookbooks fall under PDF Support.